**Three subcommands, three problems? Help me match them up.** *In the claude-api skill I see `prompt-audit`, `cost-optimize` and `latency-optimize`, and I'm unsure where they overlap.*

Match them by what is bothering you. `prompt-audit` looks only at the prompt surface: prompts, skills and tool descriptions. `cost-optimize` is the holistic pass for lowering Claude API spend, covering request shape, caching, loop structure, output, batching, effort and model. `latency-optimize` is for projects where response time, not spend, is the constraint. The overlap sits between the first two: `cost-optimize` runs the prompt audit as one sub-lever of input hygiene, so a cost pass already includes it, while an audit alone covers just that one slice of spending.